Ruth has led a congregation's building campaign before, and her records show that one in two top-level prospects gave. The gift pyramid that the Claude app drew for the new campaign, a tiered view of gifts and the qualified prospects behind them, calls for more prospects than she expects to need. Her co-chair now wants to cancel.

Both should read the figures as a stress test, not a verdict on whether to launch. The prospect ratios Claude uses, 3-to-1 or 4-to-1, are sector rules of thumb, and an organization's actual close rate might be better or worse. Since Ruth knows hers, she can state it: "Our top-tier conversion is closer to 2-to-1. Update the pyramid." The prospect counts then tighten accordingly.